To make outliers stand out automatically in a peer comparison spreadsheet, conditional formatting can color-code any value lying more than 2 standard deviations out. Two related habits keep the sheet consistent: showing percentages in percentage format rather than as decimals, and locking header rows with absolute references such as `$C$6`. All three are instructions to Claude in comps-analysis, the comparable company analysis skill in Anthropic's financial-services repository, where it ships with the market-researcher plugin.